Admin credentials on Claude Platform come in two forms that the Messages API turns away: the Admin API key (`sk-ant-admin...`) and an OAuth token whose only scope is `org:admin`. Both are meant for the Admin API, which manages an Anthropic organization under `https://api.anthropic.com/v1/organizations/*`. The restriction mostly runs the other way too. A workspace-scoped API key does not work on those organization endpoints, and `GET /v1/organizations/me` is the single exception.